**Will adding subscriptions break current integrations?**

Before approving work to let agents react to new orders, engineering manager Helen wants to know whether the customers already connected to her Model Context Protocol (MCP) server will see their messages change shape.

The MCP Events Extension (SEP-3415, created 2026-10-05, status Final) is additive and changes no existing message. It defines:

- new methods under `events/`
- new notifications under `notifications/events/`
- one new optional field on the `subscriptions/listen` filter
- five new error codes

`notifications/resources/updated` and the `list_changed` notifications are unchanged, so code that handles them needs no rewrite. Helen's team can scope the work as adding the new methods, notifications, filter field and error codes alongside what the server already does. The extension is not defined under protocol revision `2025-11-25` or earlier.